**`n_workers` in `parallel()`**

`n_workers` is the optional third parameter of `parallel()` in the Claude Cookbook "Basic workflows" notebook (December 19, 2024, sample Python, not production code). It sets `max_workers` on a `ThreadPoolExecutor`, the thread pool that runs the LLM calls, and defaults to 3.

```python
def parallel(prompt: str, inputs: list[str], n_workers: int = 3) -> list[str]:
    """Process multiple inputs concurrently with the same prompt."""
    with ThreadPoolExecutor(max_workers=n_workers) as executor:
        futures = [executor.submit(llm_call, f"{prompt}\nInput: {x}") for x in inputs]
        return [f.result() for f in futures]
```

The stakeholder example omits the argument, so its four inputs go through a pool of 3 workers. `llm_call` is the notebook's helper for making an LLM call.